# Decision Guide: Choosing and Labelling Supplier Candidates

This guide follows the rules of `supplier-quote-request`, the Claude for Manufacturing skill that prepares requests for quote (RFQs) to suppliers. The candidate list depends on which data the plant can provide and on what that data shows.

**Is the ERP (NetSuite or Infor M3) available?**
If not, candidates come only from the approved supplier table in Plant context, listed by ID, with names asked for where they are missing. The skill also asks for usage volumes directly. It still runs on an uploaded drawing and pasted quantities, but the drawing's revision cannot be compared with the item master. That check is reported as unverified, and the package counts as blocked until a person confirms the revision.

**Is the approved supplier table available?**
If not, the skill draws on ERP vendors only and flags every one as not confirmed approved.

**Are both missing?**
The skill then works with suppliers the buyer names and gives them the same label.

**How many qualified suppliers turned up?**
When there is only one, Claude is instructed to flag it loudly, because that result is itself the finding.

**Is that one supplier the implicated one?**
The skill describes this as the most serious version of single-source risk. It must be stated first, ahead of the package.

**How confident was the trigger?**
A sourcing event can begin with a supplier-caused flag, a record that ties a quality finding to a supplier. If the flag carries `confidence: low`, the skill goes ahead with an exploratory alternate-source search and labels it as exploratory. It does not present the work as a response to an established supplier failure.